A semiconductor fab exports its internal wiki into a Claude plugin, one folder per page level. The deepest page sits eleven folders down. A colleague then rezips the export with everything inside a folder called `fab-wiki/`, and the upload is refused.

The Claude Enterprise Plugins API caps a path's depth at 12 levels, and the file name is one of them. Eleven folders plus the file make exactly 12. A top-level folder that wraps the archive counts too, so `fab-wiki/` raises the depth to 13. Zipping from inside the folder, or flattening one level, brings it back within range.

Wiki exports also produce long titles, so two more limits are worth checking: a whole path may be at most 472 characters, again including the wrapping folder, and a single file name at most 255 characters.